Why did this ticket end up in that category? Many traditional machine learning models offer little insight into the answer, because their decision-making process stays largely out of view. A support team that can read a brief reason for each decision finds it easier to have confidence in automated routing and to correct it when required. Claude can supply that short explanation for each classification, which is one reason to choose it for ticket routing.